Auditing a repository, making its README search-ready, scanning for secrets before publishing, setting a launch order and submitting to MCP registries are the tasks that one Claude marketplace plugin lists as its scope. Its listing words them as "repo audit, search-ready README, pre-publish secret scan, launch order and MCP registry submissions." That plugin, made by Devkind and described as an Agent Skill for GitHub SEO (search engine optimization), is called GitHub SEO Skill by Devkind.